**Q: Compose deployment, Claude Enterprise MCP tunnel, self-issued cert. Renewed files are sitting in another directory. Copy command?**

Change into the install's deployment directory and copy the new files over the old ones:

```bash
sudo cp /path/to/tls.key data/tls.key && sudo cp /path/to/tls.crt data/tls.crt
```

Set `/path/to` to the directory that holds the new `tls.key` and `tls.crt`.

Stick with `cp` on Docker Compose. The proxy doesn't see a file that `mv` or `install` replaced, so those two commands are the wrong tools for swapping a server certificate. Copy only files that have passed the server certificate check, and repeat the copy on each install of the tunnel.